Four steps take a developer from nothing to an autonomous agent's streamed output: define what the agent is, configure where it will run, launch a running instance on a task, and stream what it sends back. Claude Managed Agents (beta) has names for the pieces involved. The definition is the *agent*, the place-to-run configuration is the *environment*, the running instance is the *session*, and the messages traded with your application are *events*. These are its four core concepts.